**Worked Example: Tracking Project Hermes with Claude in Claude.ai**

This example from Claude Academy follows a user who wants one tracker showing who is working on what, what is blocked and where things stand. Claude can produce it by querying connected emails, Slack channels, meeting notes and project tools at once, then consolidating what it extracts from their different formats.

**The request.** The user is specific about both what to track and where to look, which is the key to this kind of prompt. Four locations are named: Gmail over the past 2 weeks with the search "Project Hermes", the Slack #hermes-sprint channel, the Google Drive "Project Hermes" folder, and recent calendar meetings.

**The result.** Claude reports finding 147 Gmail messages, 312 Slack messages, 23 Drive documents and 18 calendar meetings with "Hermes" in the title. It returns a spreadsheet of 25 tasks.

**A conflict between sources.** Sarah wrote "80% done" in Slack, while her 1-on-1 notes mentioned complexity. Reconciling the two into a single view, Claude records 45% and tells the user about the adjustment.

**Digging into a blocker.** Claude also notes that Lisa's approval was escalated to the VP of Engineering, with an email thread showing 3 escalation attempts. The user follows up to pull in every related conversation:

```
The tracker shows Lisa's been blocked on approval for 4 days. Find every
mention of this blocker across Slack, email, and meeting notes. I need to
see the complete escalation history and current status.
```

Any blocker in a tracker can be examined this way after Claude creates it.